A code-review assistant runs smoothly for several turns, then a follow-up request returns a 400 error just after a teammate redeployed the repository tool server with a new tool. The application's own code didn't change. One possible cause lies in how the MCP connector (beta), which links the Messages API to remote Model Context Protocol servers, gets its tools. When a server's tool list is unpinned and changes mid-conversation, the next request can fail the prefix check on thinking blocks, and the result is a 400.

Pinning (beta) holds the list steady. Use the `mcp-client-2026-09-15` or `mcp-client-2026-11-21` beta header so the API records each server's tools in an `mcp_tool_listing` block. Then either return the assistant message unchanged under the same header, or copy the block's `tools` into the `tools` field of that server's `mcp_toolset`.